**Is there a way to tell in advance whether a message thread will take a late result from an async tool? I'd rather check than write error handling.**

You need the error handling. In the Claude Messages API, some message threads don't accept late results (results sent afterward for an earlier async call) at all, and the only signal is the error itself: a 404 with the code `thread_not_found`.

A continue request, meaning any request after the create request that starts the thread, can return this error when it sends a result. Recent activity is no guarantee, because it can happen on a thread that you have just used. Plan for `thread_not_found` every time you send a late result, and keep your own copy of the conversation so that you can replay it.